One setting shapes how every inventory rule for a crypto organization on Tres Finance is built, so Claude is told to halt and get the user's confirmation of the inventory strategy before moving on. That setting is the cost basis mode (`by_wallet` or `by_asset`), which Claude finds in `org_info.txt` after fetching the organization's data. The TRES Finance plugin's `tres-erp-rule-suggestions` skill treats it as the most important single decision in the process and handles it in Step 2, ahead of account gap analysis and rule design.